**Session budgets and the server's price list**

A session budget on a self-hosted Claude Managed Agents server is measured against the server's own prices. By default, those are Anthropic's list prices as of the release that you installed. Two uses call for setting prices yourself: counting running time, and applying a budget with your own model ID. The amount of a Managed Agents budget is given in cents, so "500" means $5.